Colleagues tend to bookmark lengthy write-ups and then forget them, but they tend to copy and try what they see in a brief post with a screenshot. An engineer who wants teammates to attempt a Claude Code technique should therefore post one screenshot and one line of context, or a quick description of the before and after. A reader skimming the channel can take in that much at a glance. Anthropic's Claude Code champion kit, a guide to spreading Claude Code within a team, recommends this format.